Before a Code-with-Claude Makers Cardputer is flashed, a local copy of https://github.com/moremas/build-with-claude has to be in place, and its location is `build-with-claude/` beneath the current working directory. On a machine that has `git`, Claude is told to choose between two commands: `git pull` if that directory is already there, and `git clone` otherwise. These directions make up part of step one of `/maker-setup`, the slash command in the cwc-makers plugin of anthropics/claude-plugins-official.